# Questions from a finance lead about Claude Platform on AWS

Claude Platform on AWS is the Claude API operated by Anthropic and purchased through an AWS account. These are questions a budget owner tends to raise before engineering signs up.

**Will we still buy prepaid credits?**
No. Usage on Claude Platform on AWS is billed through AWS Marketplace and measured in Claude Consumption Units.

**Where do we cap spending?**
Spend limits are set in the Claude Console, even though billing runs through AWS Marketplace.

**We already pay Anthropic directly. Do the two bills merge?**
They don't. The organization created by AWS sign-up is independent of the one you have today. Both can serve traffic at the same time, and while they do, billing stays separate. The existing organization keeps its current billing while workloads move over gradually.

**When does our negotiated discount start?**
A private offer's discount starts when the offer is accepted. Usage incurred before acceptance cannot be discounted afterward.

**We have a private offer for Amazon Bedrock. Does that affect timing?**
Yes. Contact your Anthropic or AWS account representative before anyone signs up, so that the discount applies from the first request.

**How does an offer from Anthropic get accepted?**
The AWS Console looks up the offer during sign-up and prompts you to accept it in AWS Marketplace.

**Which comes first when we move from an existing Anthropic organization?**
Sign-up does. If the move involves a private offer, complete the AWS Console sign-up before the offer is accepted.